`client.organization` and `ant organization`, the non-beta namespaces for the Claude Admin API methods, arrived in these releases, announced on September 30, 2026:

| Client | Version |
|---|---|
| Python SDK | 1.10.0 |
| TypeScript SDK | 0.130.0 |
| C# SDK | 12.52.0 |
| Go SDK | 1.77.0 |
| Java SDK | 2.67.0 |
| PHP SDK | 0.53.0 |
| Ruby SDK | 1.75.0 |
| `ant` CLI | 1.37.0 |

The SDKs use the first namespace and the CLI uses the second.